**Are `messages` and `tools` all I need to carry over when continuing with a server tool still waiting?**

Two cases call for one more field. A mixed `tool_use` response from the Claude Messages API contains client tool calls, which your code runs, alongside a server tool call that has no result yet. Your follow-up request carries the earlier messages, the response's unchanged content, your `tool_result` blocks, and the same `tools` array.

The additions depend on what the response contains:

- **It includes a `container`:** send that container's ID back, following the code execution tool's container reuse mechanism.
- **The waiting block is an `mcp_tool_use` block:** send the same `mcp_servers` as in the previous request.

Check for both conditions before building the follow-up.